**Q: We load everything into a warehouse and don't deal in CSV files. How does the Zoom plugin's example shape meeting records for that?**

The usage reporting guide in the Zoom plugin for Claude has an `exportToDataWarehouse(fromDate, toDate)` example that prepares records for BigQuery or Snowflake. It keeps every field of each meeting and adds two: `_ingested_at`, an ISO timestamp of the current time, and `_source`, set to `'zoom_api'`. The insert step is written for BigQuery and targets the `meetings` table in the `zoom` dataset. The example calls `getAllMeetings` and `bigquery` without defining them.

```javascript
async function exportToDataWarehouse(fromDate, toDate) {
  const meetings = await getAllMeetings(fromDate, toDate);

  const records = meetings.map(m => ({
    ...m,
    _ingested_at: new Date().toISOString(),
    _source: 'zoom_api'
  }));

  await bigquery.dataset('zoom').table('meetings').insert(records);
}
```